**Changing existing Poptin popups and forms from Claude**

An existing Poptin popup or embedded form may need to be inspected, given a new name, paused, resumed, moved to a different domain or deleted. A user may also ask what the current limits are on creating and designing popups. Both kinds of request go to the same skill in the Poptin plugin for Claude ("Email Marketing & Pop Ups - Poptin"), which is named `manage-poptin-popups`.